**What comes back after redacting a memory version on the Claude API**

A memory in a Claude API memory store has a history, and each entry in it captures two things: a single change, and who was responsible for it. When a developer redacts such an entry by calling Redact a Memory Version, a beta endpoint reached with a POST to `/v1/memory_stores/{memory_store_id}/memory_versions/{memory_version_id}/redact`, the response is a history entry of this kind. Its type name is `BetaManagedAgentsMemoryVersion`.